A user in Cowork still needs to review a skill's test results even though Claude has no browser or display there. The solution is a standalone HTML version of the results viewer, which the user opens in their own browser through a link from Claude. Since no server is running, clicking "Submit All Reviews" downloads the comments as `feedback.json`, and Claude may need to ask for access before reading it. The skill-creator skill in anthropics/claude-plugins-official has Claude produce this file by generating its eval viewer with `--static <output_path>`.